**Q: Mac person here. What would a Command-click or shift-click look like coming from Claude's computer use tool, and when do I let go of the key?**

With `computer_toolset_20260801`, modifiers arrive in the click's optional `text` field. This shift+click could extend a selection:

```json
{
  "type": "tool_use",
  "id": "toolu_01Qg8m3XqC5aRy7tD2eS4jUg",
  "name": "left_click",
  "toolset_name": "computer",
  "input": { "coordinate": [500, 300], "text": "shift" }
}
```

The accepted values are `shift`, `ctrl`, `alt` and `super`, or several joined with `+`, as in `ctrl+shift`. The Command key (or Windows key) is `super`. Release the modifiers as soon as that click or scroll finishes. This differs from `hold_key`, which keeps a key down for a given duration.